**Where the site rules go when there is no tools array entry to copy**

A freight broker is moving its port-news monitor from the Messages API to Claude Managed Agents. The old version limited Claude to a few shipping-news sites and capped how much of each page it read. The developer cannot tell where those rules belong now.

On Claude Managed Agents, web fetch, the tool that retrieves webpages and PDFs, is on by default as part of the agent toolset. Its settings go on the toolset's `web_fetch` entry, which accepts:

- `allowed_domains`, to fetch only from listed domains
- `blocked_domains`, to never fetch from listed domains; it cannot be combined with `allowed_domains`
- `max_content_tokens`, an approximate limit on fetched text that does not apply to PDFs

The monitor sets `allowed_domains` and `max_content_tokens` there. Some Messages API options do not carry over: Managed Agents offers web fetch without `max_uses`, `citations` or `cache_control`.